# Decision guide: should the client run this custom tool call?

In a Claude Managed Agents session created with `async_tools={"type": "enabled"}`, a Python client sees calls to custom tools (tools that its own code executes) as `agent.custom_tool_use` events, both live and when it replays history after a reconnect. Ask these questions about each one.

**Does the call already have a result?** If so, skip it. Build a set of closed call IDs from the result events:

```python
def note_result(event) -> None:
    if event.type == "user.custom_tool_result":
        closed.add(event.custom_tool_use_id)
    elif event.type in ("agent.tool_result", "user.tool_result"):
        closed.add(event.tool_use_id)
    elif event.type == "agent.mcp_tool_result":
        closed.add(event.mcp_tool_use_id)
```

Test `call.id in closed` again inside the tool, just before a step that can't be undone.

**What is `evaluated_permission`?** With `"allow"`, run the tool in a background thread. With `"deny"`, leave it unexecuted. With `"ask"`, begin an approval in its own thread and move to the next question.

**Did this client approve it?** Keep a local set of the call IDs that you allowed. A `user.tool_confirmation` with `"allow"` in the events isn't sufficient alone. For an `"ask"` call absent from your set, refuse and answer with a `user.custom_tool_result` whose `is_error` is `True`.

**Is the calling subagent thread still alive?** After a reconnect, the history may hold a call from a subagent thread that has terminated. A client that follows `session.thread_status_terminated` events can drop it; one that doesn't may run it.

**Can you trust your records?** Python sets and dictionaries for handled events, closed calls and approvals vanish when the process restarts. They are adequate when one process created the session and runs a single turn at a time. Beyond that, record each call's event ID before starting it, and its result before sending it, in storage that outlives the client.